**Q: My understanding is that Zoom Events registration questions use the same scopes whether they're attached to an event or to a ticket type. Is that right?**

That's right. In the granular OAuth scopes reference of the partner-built Zoom plugin (in Anthropic's knowledge-work-plugins repository), listing registration questions uses `zoom_events:read:list_registration_questions` both for an event and for a ticket type. Updating them also shares one scope across the two cases, and that reference spells it "registraion", without the second "t" that the listing scope has:

```
zoom_events:read:list_registration_questions
zoom_events:update:registraion_question
```

Both scopes are also available with an `:admin` suffix, which makes the update form `zoom_events:update:registraion_question:admin`.